**Q: ✓, ⚪, ✗ in the litigation-legal setup report. Meaning?**

They are the three statuses that the `/cold-start-interview` skill in the litigation-legal plugin (anthropics/claude-for-legal) tells Claude to assign to each integration:

```
- ✓ [Integration] — connected (tested)
- ⚪ [Integration] — configured but not verified. Open your MCP settings to confirm.
- ✗ [Integration] — not found. [Feature] will fall back to [manual alternative]. [How to connect.]
```

A ✓ requires a successful response to a simple MCP tool call, such as a list or search. Configuration alone never earns it. A ⚪ is used when Claude has no way to probe the connection, and it comes with a one-line how-to. A ✗ names the manual fallback for the affected feature and explains how to connect.